A knowledge manager wants to follow four particular law firms automatically and cannot tell which of them publish feeds. The Regulatory Source Catalog for the reg-feed-watcher skill, in Anthropic's claude-for-legal regulatory-legal plugin, covers all four. Hogan Lovells offers per-practice RSS sub-feeds at `https://www.hoganlovells.com/en/rss`. Covington & Burling publishes topic blogs (InsidePrivacy, Global Policy Watch, Inside Global Tech and Inside Tech Media), each a WordPress-style site with a standard `/feed` endpoint that should be verified per blog. WilmerHale and Wilson Sonsini are different: no consolidated public RSS feed was located for either, and email subscription is their primary channel. She can add feeds for the first two and subscribe by email to the others. Law firm alerts are secondary sources in the catalog, to be traced back to the regulator. URLs were verified as of May 2026.